Testing is the state in which every new Linked billing app (Claude Platform OAuth, beta) begins. In this state, only test users, the people you name, can link their organizations to the app. Opening the app to your customers takes further steps: you prove your domain, you publish the app, and Anthropic reviews it. An organization that Anthropic invoices for API usage skips the review.